**Enter ARN manually** is the fallback in the Claude Console for adding a key that doesn't appear in the **KMS key ARN** list. It applies to customer-managed encryption keys (CMEK) on Claude Platform on AWS. Normally you select your AWS KMS key from the list, and when it is missing you click this option, paste the ARN, and click **Add**. Paste the ARN of the key itself. Anthropic rejects alias ARNs, even though the key may carry an alias such as `anthropic-cmek`, and it also rejects multi-Region keys.